**List Sessions on Amazon Bedrock: method and URL**

List Sessions is the beta Claude Managed Agents endpoint on Amazon Bedrock that returns a list of sessions. It is called with GET, and its path is `/anthropic/v1/sessions`. The full address puts that path on a regional Bedrock host:

```
GET https://bedrock.$AWS_REGION.amazonaws.com/anthropic/v1/sessions
```

`$AWS_REGION` is a placeholder for the AWS region and forms part of the hostname, between `bedrock.` and `.amazonaws.com`. Filters such as `agent_id`, `include_archived` and `limit` are optional query parameters on this URL.